An IT administrator at a university bookstore chain tracks the keys that Claude uses from Slack in a spreadsheet. It has drifted, because colleagues also add keys by hand in claude.ai.

Listing a Claude Tag Bundle's credentials replaces the spreadsheet. A Bundle holds credentials for outside services, and the Claude Tag API (beta, Claude Enterprise organizations only) lists them for an audit or to find an ID. With the Python SDK:

```python
import anthropic

client = anthropic.Anthropic()

credentials = client.beta.organization.claude_tag.bundles.credentials.list(
    "capp_011CZkZjLP1cWxj5EtMmdgbq"
)

for credential in credentials:
    print(credential.id, credential.display_name)
```

The response is a paginated list, newest first, and iterating over it automatically fetches more pages as needed. It includes credentials that people added outside the API, such as in claude.ai, so his colleagues' additions appear too. The Enterprise Admin API key needs the `read:claude_tag` scope.